The `--no-browser` flag of `claude mcp login` stops the command from opening a browser on the machine where it runs. It's useful with Claude Code's Remote Control, which lets you drive a local session from a phone or another computer, because the machine hosting the session might not be the device in front of you. The command prints a claude.ai authorization link, which you then open on your own device.

```bash
claude mcp login "claude.ai Slack" --no-browser
```